Claude Tag is multiplayer, proactive and in Slack, according to Boris Cherny, creator of Claude Code at Anthropic. In his Office Hours interview with Ramp's Rahul Sengottuvelu and Austin Ray, Cherny said it "sounds pretty similar to Inspect in a lot of ways," referring to Ramp's internal background agent. He also said Anthropic has a bunch of internal tools really similar to the ones Ramp described, and that Claude Tag has taken over a lot of special-purpose bots.